**Q: My manager wants our Claude bug-triage agent to produce a detailed memo, on the theory that longer write-ups are more accurate. Is there evidence either way?**

Anthropic tested a small agent that triages bug reports under three final-answer instructions, three runs each, holding the model and tools constant. The measurement used an earlier model than Claude Haiku 5.5, Claude Sonnet 5.5, Claude Opus 5.5, and Claude Fable 5.2.

| Final-answer format | Cost per run |
| --- | --- |
| One line | $0.49 USD |
| Two lines (the original) | $0.57 USD |
| Memo with six headed sections | $1.40 USD |

Against the correct labels, all three scored between 78% and 85%, within run-to-run noise of each other. In that test the format changed the price far more than the accuracy, so request the memo only if someone will read it.